Inner TLS is what keeps payloads private on Cloudflare's network, which provides the transport for MCP tunnels on Claude Platform (research preview). This encryption runs from Anthropic's back end to your proxy, which terminates it with a certificate only you hold, so Cloudflare cannot read requests or responses. Cloudflare does still receive connection metadata. Because Anthropic waits for a registered certificate authority (CA) certificate before connecting to a tunnel, payloads are always encrypted while crossing Cloudflare.